**What stays on disk after a Claude Code agent team ends**

After the lead session exits normally, a team's tasks remain on your machine while its configuration directory is deleted. The surviving data is the task list in `~/.claude/tasks/{team-name}/`, and the setting that governs its retention is `cleanupPeriodDays`. The deleted directory is the one containing the team config, `~/.claude/teams/{team-name}/config.json`. In both paths, `{team-name}` is derived from the session: the prefix `session-` plus the session ID's first eight characters. Agent teams in Claude Code are experimental and run only with `CLAUDE_CODE_EXPERIMENTAL_AGENT_TEAMS=1` set.